`Successfully` appears in the success lines of Claude Code `claude plugin` shell commands only under some output conditions. In a terminal, the word is left out, so an install reports `Installed plugin:`. When stdout or stderr isn't a terminal, the word stays, and the line reads like this:

```
Successfully installed plugin: formatter@my-marketplace (scope: project)
```

The wording depends on where the output goes.